**Echoing ANTHROPIC_API_KEY to check it**

`ANTHROPIC_API_KEY`, the environment variable from which Claude Code takes an API key, can be inspected directly with `echo`. The command belongs in a terminal outside of Claude Code, and its syntax depends on the platform.

macOS/Linux:
```
echo $ANTHROPIC_API_KEY
```

Windows CMD:
```
echo %ANTHROPIC_API_KEY%
```

Windows PowerShell:
```
echo $env:ANTHROPIC_API_KEY
```

The check matters because Claude Code prioritizes a key in this variable over an authenticated subscription.